**The wait tool's entry and its limit**

The wait tool is declared in the `tools` array of a Claude API request with this entry:

```json
{ "type": "wait_20261101", "name": "wait", "max_wait_seconds": 600 }
```

It belongs to async tools, which need a supporting model, and gives Claude a way to wait for a result. Lacking it, Claude could only check on the work over and over or end its turn with nothing to say. Claude is told the value of `max_wait_seconds`, but the API doesn't enforce it. Applying the limit is the application's job.